Every morning a ferry-booking assistant built on the Claude API looks up fares and sailing dates for island travelers. Its test suite now fails nine answers, yet each one matches the operator's current timetable. The expected answers were typed in last spring.

The problem is staleness in the eval, the scored set of cases that measures the assistant. Any case whose answer depends on live facts is exposed to it: prices, dates, API responses and library versions all change. The grader compares output with a gold answer, meaning the stored reference, and a stale key marks a currently correct answer as wrong.

The audit question for such cases is when the gold answers were last verified. The developer finds every case that mentions a fare or a date, checks its gold answer against today's timetable, and only then reads the failures as evidence about the assistant.